Building a map layer and styling it, uploading a file, managing annotations like pins and polygons, and sharing a map are all tasks that the Felt Maps listing on the Claude marketplace says Claude can perform. Layers are built and styled with Felt Style Language (FSL). The component that lets Claude do these things is the Felt MCP (Model Context Protocol) server.